**How can I tell whether a new thread belongs to a workflow run?**

*New to Claude Managed Agents. My coordinator delegates to subagents and also starts dynamic workflow runs, and new threads keep appearing. I want to group them in my UI.*

Check `workflow_run_id` on the `session.thread_created` event. Managed Agents (beta) emits that event on the session stream whenever a new thread is created, a thread being the isolated event stream that one agent runs in. For a thread that belongs to a dynamic workflow run, a run the agent starts for work with many pieces, `workflow_run_id` holds that run's id. For any other thread it is `null`.

The event also carries `session_thread_id` and `agent_name`. You can group threads that share a `workflow_run_id` under their run and list the `null` ones separately.